# Worked example: sorting six features into MCP primitives

**Problem.** A team plans a Model Context Protocol (MCP) server for software developers and lists six features: a slash command, the contents of a project file, a way to write a file, a menu option, the repository's git history, and a way to send an API POST request. Which MCP primitive does each feature match?

**Background.** In MCP specification version 2026-07-28, servers provide primitives, the fundamental building blocks for adding context to language models. Primitives are what enable rich interactions between clients, servers, and language models. All six features on the team's list are examples that the specification itself gives.

**Step 1: find what the user invokes.** The slash command and the menu option belong together. Both are MCP's examples of Prompts, the user-controlled primitive.

**Step 2: find the contextual data.** File contents and git history are information for the model. They are MCP's examples of Resources, the application-controlled primitive.

**Step 3: find the actions.** Writing a file and sending an API POST request both do something. These two are MCP's examples of Tools, the model-controlled primitive.

**Result.**

| Feature | Primitive | Control |
| - | - | - |
| Slash command | Prompt | User |
| Menu option | Prompt | User |
| File contents | Resource | Application |
| Git history | Resource | Application |
| File writing | Tool | Model |
| API POST request | Tool | Model |

Files appear twice in the result under different primitives. A file's contents are an example of a Resource, whereas the act of writing a file is an example of a Tool.